**Inline DLP in Claude for Government**

An inline DLP (data loss prevention) or content-inspection gate is not part of Claude for Government. Two inspection points exist instead. The agency's own network proxy sees the traffic routed through it. Claude Desktop's OpenTelemetry export sends tool-call metadata to the agency's collector for review after the fact, covering tool name, connector, outcome, duration, and approval status.